**Q: A coworker told me to "open a Claude Code session" and type a slash command. How do I get a session going in the first place?**

There are two entry points. In Claude Desktop, you open the tab labeled "Code". If you prefer the command line, run this in your terminal:

```
claude
```

Either route puts you in a Claude Code session. From there you can type commands such as `/model`, which works in both Claude Desktop and the terminal and lets you choose a Claude model from a menu, or `/status`, which tells you the model that is active right now.